Claude Duet (research preview) is a proactive agent that drafts replies and can take actions in the apps you connect, and it can get things wrong. It may misread a thread or miscalibrate what's urgent. For that reason, review every draft and every approval request before you confirm it. An approval request is the message in which Claude Duet shows an important action it's about to take, such as sending an email or making a purchase, and waits for you.